Unlike ordinary user events, the `user.interrupt` event in Claude Managed Agents does not wait its turn. It goes ahead of any pending user messages and forces the session into `idle`, which makes it the right mapping for "stop", "nevermind" or "cancel" commands. A session paused at its budget is the exception: there the event is accepted but ignored, is never persisted, and changes nothing.